**CMS Coverage connector in Claude: which tools handle national-level Medicare policy?**

There are four national coverage tools, all limited to Medicare Part B:

- `search_ncds` finds National Coverage Determinations (NCDs), the official policies that apply nationwide.
- `search_nca_cals` tracks coverage analyses and letters.
- `search_medcac_meetings` surfaces advisory committee discussions.
- `search_technology_assessments` locates clinical evidence reviews.

Pick by what you are after. When you want the official nationwide policy itself, `search_ncds` is the match. When you want clinical evidence reviews, `search_technology_assessments` fits, and committee discussion is the job of `search_medcac_meetings`. Regional policies are handled by a separate group of local tools, such as `search_lcds`.